`--post-session-hook-timeout-sec` sets how long a Claude Code self-hosted runner waits for the `post-session` lifecycle hook, the script that runs between the Claude Code child's exit and workspace teardown. The default is 60 seconds, and the wait applies on every session end, including runner shutdown. The hook's exit status never affects the session outcome: a failure is logged and ignored. Self-hosted environments are in public beta on Team and Enterprise plans.